**The `claude-code/shader` module**

`claude-code/shader` is the module Claude Code provides to a mod's shader file, the TypeScript code that colors an animated backdrop in the Desktop app's Code tab (Claude Code v2.1.326 or later). Its exports include `length`, `max`, `min`, `mix`, `picture`, `pointers`, `shader`, `smoothstep`, `values`, `vec2`, `vec3` and `vec4`. `picture(pixel => ...)` defines a pass, a function called once per pixel that returns that pixel's color. The file's default export is `shader({ passes: [...] })`, and the passes run in order.

```typescript
import { picture, shader, vec3, vec4 } from 'claude-code/shader'

const glow = picture(pixel => {
  const color = vec3(0.25, 0.55, 1)
  const alpha = 0.7
  return vec4(color * alpha, alpha)
})

export default shader({ passes: [glow] })
```